Claude in Slack may tell you what a page says and, in the same thread, report that it can't open the link to that page. The content came by a different route from the blocked one. Claude Tag has a way of finding pages that runs on Anthropic's servers, works without any setup, and returns content from the matching pages, often enough to answer the question. That route is web search.